Rafael, a tech lead, ran `/context` in Claude Code and saw his `CLAUDE.md` instruction file listed as loaded. Claude still skips one of his rules, which reads "keep things tidy" and sits near the bottom of a very long file.

Once `/context` confirms that the file loaded, the likely problem is the way the instruction is written. Adherence drops in three situations: the instruction is vague enough to be read in several ways, two files give conflicting direction, or the file has grown so long that individual rules get less attention.

Rafael's rule hits two of those. He should replace the vague wording with something specific, such as naming the folder where test files belong, and shorten the file. He should also check that no other file tells Claude something contradictory.